**I'm writing type definitions for the Claude API's beta organization rate limit objects. I assumed `BetaOrganizationRateLimitValue` holds the limit as a string, something like "requests per minute: N" packed into one field. Is that right?**

No, the object splits that information into two fields with different types. The `type` field is a string that names the limiter type, meaning which kind of limit is being described. The `value` field is a number, and it gives the configured limit value for that limiter type:

```
BetaOrganizationRateLimitValue object
  type: string
  value: number
```

So your definition should declare `type` as a string and `value` as a number. To interpret a `value`, read the `type` next to it, since the number is the limit configured for that particular limiter.